Coaches using a rowing-training planner on Claude Opus 5.5 want to read why a week's sessions were arranged as they were. The reasoning blocks in each response arrive with no text in them.

Claude Opus 5.5 defaults to the `display` value `"omitted"`. That option, inside the Messages API `thinking` field, determines what reasoning blocks contain:

- `"summarized"` fills them with summary text.
- `"omitted"` leaves them empty.
- `"updates"` also leaves them empty, and it needs the `thinking-display-updates-2026-08-18` beta header.
- `"titles"` gives zero or more thinking titles if the response is streamed, and it needs the `thinking-display-titles-2026-12-01` beta header.

Readable explanations call for `"summarized"`, which requires no beta header:

```json
{
  "thinking": {"type": "adaptive", "display": "summarized"}
}
```

The text is a summary of the reasoning. When Claude skips thinking on a request, there is no block to show.